**Verifying an agency email domain in Claude for Government**

*How do I prove our agency owns its email domain? I don't have access to DNS myself.*

You don't need DNS access, but you will need your DNS administrator's help. As a tenant administrator, open the Claude for Government setup wizard and go to the Domains step. Start with the agency domain in your own email address. If it isn't verified yet, enter it and select **Claim**. The page then shows a DNS record to publish. Pass that record to your agency's DNS administrator, who publishes it. Once the record is live, return to the Domains step and select **Verify now**.